Incognito chats in Claude are temporary conversations that aren't saved to chat history, and Claude doesn't pull from them when it searches previous conversations. They are available to all Claude users: Free, Pro, Max, Ultra, Team, and Enterprise. To open one, start a new chat outside of a project and click the ghost icon in the upper right corner. On an Enterprise or Team plan account, incognito chats are still included in standard data exports and follow the organization's data retention policies.